**We get Claude through Google Cloud under the Anthropic managed offering. How do I even reach the Claude Console to set up my own key, and what must be ready?**

On Claude Models on Google Cloud (Anthropic managed), you open the Claude Console from Google Cloud.

For customer-managed encryption keys (CMEK) with Google Cloud KMS, follow the Claude Platform prerequisites plus those that name no product. That means a workspace that retains data (ideally new, because existing data stays under Anthropic's key), CMEK turned on for your organization, the Compliance API on, Access Transparency approval from Anthropic, and your Anthropic organization ID. The Google Cloud prerequisites apply too. One Claude Platform item differs: you need the `roles/claude.admin` IAM role instead of Organization Admin.